**Q: I've worked with the Zoom Video SDK for Linux a little. To get other people's audio, I believe I need both a subscribe call on the audio helper and callbacks in the delegate. True?**

True, both parts are needed. The Zoom plugin's video-sdk skill, in Anthropic's knowledge-work-plugins repository, says that to receive others' audio you subscribe via `subscribe()` and implement the audio callbacks in `IZoomVideoSDKDelegate`, the interface where an app implements SDK callbacks. The `subscribe()` method belongs to `IZoomVideoSDKAudioHelper`, which you get from the root `IZoomVideoSDK` object, and it subscribes to raw audio callbacks. Its counterpart is `unSubscribe()`, spelled with a capital S.

```cpp
IZoomVideoSDKAudioHelper* audio = video_sdk_obj->getAudioHelper();

audio->subscribe();
audio->unSubscribe();
```